**A billing error that can turn up mid-stream**

Checking only the HTTP status isn't enough when you stream Claude API replies that are billed to a customer through linked billing, a beta part of Claude Platform OAuth. A handler built around the Anthropic SDK's error class for each status covers refusals that arrive as error responses, but one linked billing code can also be delivered within the streamed reply itself. That code is `linked_organization_billing_unavailable`.